/grant-reporting, the Claude for Nonprofits skill in Claude Cowork that drafts grant reports, marks gaps openly. If the report needs a figure or an explanation that isn't in the organization's documents, Claude adds a placeholder in brackets. Claude also asks the user for what the documents can't explain, like why a result came in under the goal. Wherever the draft has a placeholder, the user adds the missing figure or writes the explanation.